**Where does a renewed certificate go on Helm?**

When a Claude Enterprise MCP tunnel is installed with Helm, a renewed certificate and key go into a Secret. Change to the directory with the new files and run the pipeline below, which updates `tunnel-tls`, the Secret named by `serverCertSecret`. Pods found in `Init` afterwards should be deleted so that they restart, and in that case the `mcp-proxy` log check is skipped.

```bash
kubectl -n mcp-tunnel create secret generic tunnel-tls \
  --from-file=tls.crt --from-file=tls.key --dry-run=client -o yaml |
  kubectl -n mcp-tunnel patch secret tunnel-tls --patch-file /dev/stdin
```